An administrator who wants on-demand loading of MCP tool schemas on Microsoft Foundry, or on another Claude Desktop on 3P deployment with MCP tool search off by default, should first confirm that the proxy or provider forwards and accepts Claude Code's experimental beta headers and fields. Enabling the feature there ends the suppression of those betas, and a route that can't handle them can produce HTTP 400 failures. The switch is the `toolSearchEnabled` key, set to `true`. The environment variable `ENABLE_TOOL_SEARCH` with the value `true` won't enable it.